A legal operations manager named Tobias has three things on his desk: the name of a law that a colleague mentioned, a passage of regulatory text in an email, and a guidance document. He wants to know which of them he can hand to Claude for comparison with his company's AI practices.

Any of them works with the reg-gap-analysis skill in the ai-governance-legal plugin, part of Anthropic's claude-for-legal repository on GitHub. The skill's argument can be a regulation name, pasted regulatory text, or an attached document. With a name, the command looks like this:

```
/ai-governance-legal:reg-gap-analysis "EU AI Act high-risk provisions"
```

The plugin name comes first, then a colon and the skill name, then the argument. For the email, Tobias pastes the text instead. For the guidance document, he attaches it.